triage-nda, the NDA screening skill in Anthropic's Legal plugin (anthropics/knowledge-work-plugins), checks four things about the receiving party's obligations. The standard of care should be reasonable care, or at least the same care the party gives its own confidential information. Use should be limited to the stated purpose. Disclosure should be limited to those with a need to know who are bound by similar obligations. Last, the NDA should impose no onerous obligations, meaning impractical requirements such as encrypting all communications or maintaining physical logs.